A worker in self-hosted Claude Managed Agents is a program that takes work from the server and runs the agent's shell and file tools in a sandbox. Connections go from the worker to the server, just as they do from your applications. The server never connects to a worker. Each piece of work that the server hands over comes with a token, and the server generates that token itself.